To point a Claude Enterprise MCP tunnel at one of your servers, write the server's address as scheme, host and port with nothing after the port, as in `http://10.0.12.7:9000`. Give it a name, such as `search`, that sticks to lowercase letters, digits, and hyphens. An address that begins with `https://` needs one more thing in the proxy settings: either `include_system_cas` or a mounted `ca_file`. The named address is called a route, and the tunnel stack needs one or more of them.